**`type=precedent` in the S&P Global IB/M&A tear sheet**

`type=precedent` is the marker that the investment banking / M&A reference of S&P Global's tear-sheet skill has Claude add to comparable transactions. Claude appends these transactions to `/tmp/tear-sheet/ma-activity.csv`, the file that already holds the company's own deals, and the marker tells the two kinds apart. The search for them, run data permitting, uses the specific industry found in the profile query: for example "cloud observability software M&A transactions", not "technology M&A".